How many paused turns does it take before the 1-hour prompt cache stops costing more than the 5-minute cache? For an issue triage job that Anthropic ran on Claude Fable 5.1 in August 2026, the answer was 3.1% of turns. The figure compares only those two settings, and it does not cover a 5-minute cache held open by keep-alive requests (`max_tokens: 0` calls on the unchanged prefix). This share of paused turns is the break-even.